Engineers scoping security work for a Claude Enterprise organization should first decide whether they are writing a server or a client. Operating an HTTPS endpoint that receives calls from Anthropic and returns verdicts means running an AI security server, which Inference hooks require. Writing code that issues requests to Anthropic's API and collects records afterward means using the Compliance API.